# Reading session status with async tools in Claude Managed Agents

When a Managed Agents session is created with `async_tools={"type": "enabled"}`, the agent can go on working while tool calls run, and the scripts it starts to make those calls can stay open. The session's status, `running` or idle, then answers some questions well and others poorly.

Status determines runtime cost. Runtime accrues for as long as the session is `running`, even if the agent does nothing but wait for a script or for a call the server runs. A call that waits on the client accrues none once nothing else runs and the session is idle. After a refusal or an error, open scripts accrue runtime while they work, and can accrue it while the server has them paused because the agent has a lot of unread output.

Status does not list what the client owes. A call can wait for an answer during `running`, so the most recent idle might leave it out. A reconnecting client finds such calls in the event history and remembers event IDs to avoid a double start. Following a restart that memory is gone and the history includes answered calls, so the client checks its own record first. For a recorded call it sends the result when it has it, or an error result stating that the outcome is unknown if the work was lost.

Nor does status reflect every process. In a cloud environment, a process left in the background by a `bash` call doesn't keep the session `running`, and it can stop when the sandbox gets no calls for a few minutes. The shell itself, shared by a thread's scripts, can restart at any time.

Finally, an open script postpones outcome evaluation, which begins only when no script is open or a stop ends the turn.